Mei had a background Claude Code job running in its own copy of her repository, and she had dropped a hand-tuned `.env` file into it. She assumed that file would keep the folder from being cleaned up.

It won't. Claude Code runs a periodic sweep that removes worktrees (separate git working directories) created for subagents and background sessions once they pass the `cleanupPeriodDays` age. The sweep spares a worktree that still holds work, and work means changed files, untracked files or unpushed commits. Gitignored files are not counted, so if nothing else keeps it, a worktree whose only extra content is an ignored `.env` can be removed along with that file.

Mei should copy any gitignored files she needs out of the worktree before the sweep reaches it.